Web search results in the Claude Messages API can be narrowed in two ways, and a `web_search_20250305` entry has to pick one since the two can't be used together. Keeping certain sites out of results altogether calls for listing them as strings in `blocked_domains`. Restricting results to a known set of sites and nothing else calls for `allowed_domains` instead. This entry excludes one domain:

```json
"tools": [
  {"type": "web_search_20250305", "name": "web_search", "blocked_domains": ["example.net"]}
]
```